**Test plan for a tool-approval client**

These cases exercise a client that answers approval requests from Claude Managed Agents sessions. The client replies with `user.tool_confirmation` events.

**Case 1: detecting the pause.** Trigger a tool whose policy is `always_ask`. Expect a `session.status_idle` event whose `stop_reason.type` is `requires_action`. Assert that the client recognizes it and replies, since the session stays paused until a confirmation arrives. Async tools are an exception: only the call that asks for confirmation waits, and `session.status_idle` might not come.

**Case 2: the identifier.** Inspect the outgoing `tool_use_id`. It must be the event ID, beginning `sevt_`, of the event that caused the pause. Fail the test on any `toolu_` ID. Run the case for all three triggering events: `agent.tool_use`, `agent.mcp_tool_use` and `agent.custom_tool_use`.

**Case 3: several calls waiting.** With two approvals outstanding, assert that the client can place both answers in a single `events` request:

```json
{ "type": "user.tool_confirmation", "tool_use_id": "sevt_run01", "result": "allow" }
{ "type": "user.tool_confirmation", "tool_use_id": "sevt_run02", "result": "deny", "deny_message": "List the directory first" }
```

**Case 4: pauses under `auto`.** The `auto` policy has the server run, deny or pause each call. A paused call takes the same `user.tool_confirmation` event, so it should follow the same code path as Case 1. Do not assert a fixed outcome per tool name: the server decides call by call, weighing the tool, the input of that call and the session content so far, so two calls to one tool can end differently.

**Case 5: nothing to confirm.** Assert that the client sends no confirmation for an event whose `evaluated_permission` is not `"ask"`. Such a confirmation is rejected with a 400.